**The `/rc` indicator in Claude Code**

The `/rc` indicator appears in an interactive Claude Code terminal session while Remote Control is connected. Remote Control is the feature that lets claude.ai/code or the Claude mobile app continue a session running on your machine. The indicator is a link to that session on claude.ai. It normally sits in the footer, but in fullscreen rendering you find it by scrolling to the top of the conversation. Claude Code hides the indicator when the terminal is too narrow to fit it, so a missing indicator in a narrow window does not by itself show that the connection is down.